A property listings pipeline turns agents' free-form notes into database rows. The developer wrote retry loops for two worries: Claude answering in prose instead of calling a function, and a call whose arguments don't fit the expected fields.

The Claude API addresses both with two settings used together. Setting the `tool_choice` type to `any` requires a call to one of the tools. Strict tool use, enabled by `strict: true` on the tool definitions, makes inputs match the schema. On Claude Opus 5 in Python:

```python
tools = [{
    "name": "save_listing",
    "description": "Saves one property listing to the database.",
    "strict": True,
    "input_schema": listing_schema,  # your JSON Schema
}]

response = client.messages.create(
    model="claude-opus-5",
    max_tokens=1024,
    tools=tools,
    tool_choice={"type": "any"},
    messages=[{"role": "user", "content": notes}],
)
```

The pairing guarantees a tool call with schema-matching inputs. It needs a model that accepts forced tool use; Claude Fable 5.2 and 5.1, Mythos 5.2 and 5.1, Opus 5.6 and 5.5, and Sonnet 5.6 and 5.5 return a 400 error for `any`.